**I figured I could answer the quick tool call in one message and leave the `wait` call from the same response open until my job finishes. Is that the pattern?**

It isn't. On the Claude API, one message answers every call of a response, so leaving `wait` unanswered (holding it) would delay the other tool's first result too. With async tools, when a response calls `wait` along with another tool, don't hold the wait call. Answer it together with the other call.

This covers more than your custom tools. It includes a server tool call or an MCP connector call that has no result. Holding is for a response where `wait` is the only call and an async call is still running.